**We're bringing Claude Code into our company. Do we have to go through Anthropic, or can it use our cloud account? And is that the same choice as running its sessions on our own machines?**

Either route works. An organization can deploy Claude Code directly through Anthropic, using Claude for Teams, Claude for Enterprise or the Anthropic Console. It can instead go through a cloud provider such as Amazon Bedrock, Claude Platform on AWS, Google Cloud's Agent Platform (formerly Vertex AI) or Microsoft Foundry.

Your last question is a separate decision. The deployment options above determine where model inference runs. Running Claude Code cloud sessions on compute that your organization operates is handled by a different feature, called self-hosted environments.